A handler written around the wording of a refused project delete will miss the same refusal on a file delete. In the Claude Compliance API's new projects experience, organization compliance settings, as opposed to key scopes, can stop both calls with a 403. The project version reads `The project's organization has compliance settings under which only an API key created in that organization can delete this kind of project. Nothing was deleted.` and the file version is worded differently. The dependable thing to compare across both calls is the error code carried in `error.details.error_code`.